A mobile developer wants to reuse part of a demo from Anthropic's staff collection in his own app, and his business partner asks under which terms that code is offered.

The demo comes from the GitHub repository anthropics/claude-code-playground, which is licensed under the Apache License, Version 2.0. The README points to the `LICENSE` file for it. One qualification matters: individual entries may include third-party components under their own licenses, and those are noted in the entry.

Two places therefore need checking. He reads `LICENSE` for the repository's terms, then opens the folder of the entry he wants and looks for any note on third-party components. The README also states that Claude and Anthropic are trademarks of Anthropic, PBC, and that third-party names belong to their owners.